Each new hire on Yuki's research software team spends the first morning setting up a `gcloud` login or copying a key file so that Claude Code can reach models on the company's cloud account. Yuki keeps a long checklist for it.

When managed from the Enterprise Admin Console, Claude Code can sign developers in to the organization's cloud provider with in-app Google, Workforce Identity, or Entra ID sign-in. On a Claude Code version that has the chosen sign-in, the developer runs `/login`, and VS Code users run this in a terminal:

```
claude auth login --organization-gateway
```

Claude Code refuses each prompt until the developer signs in, and the developer's own cloud credentials stop signing model requests. Commands, hooks, and MCP servers don't use the in-app sign-in. With the `broker` flow, these changes need browser sign-in allowed and Claude Code 2.1.345 or later.